**Our PHP developer copied `claudeProjectId` from the Java team's code for matching report rows to project names. Aren't Java and PHP spelled identically?**

Only for the name field. PHP capitalizes `ID` where Java writes `Id`. When you match rows of a Usage and Cost Analytics API project report to the Get Chat Project Usage or Get Project Usage response of the Claude Enterprise Analytics API, the SDK spellings are:

| API field | Java | PHP | C# and Go |
| --- | --- | --- | --- |
| `claude_project_id` | `claudeProjectId` | `claudeProjectID` | `ClaudeProjectID` |
| `project_id` | `projectId` | `projectID` | `ProjectID` |
| `project_name` | `projectName` | `projectName` | `ProjectName` |

Your PHP code therefore compares `claudeProjectID` with `projectID` and reads `projectName`. Grouping by project is in beta and limited to Claude Enterprise organizations with access to project tags.